A solar-installation company prototyped its site-survey agent in Python and is now porting the provisioning service to Go. The engineer's direct translation of the method names doesn't compile. Claude Managed Agents (beta) exposes the same six environment lifecycle operations in each SDK, but Go spells them differently:

| Python / TypeScript (`client.beta.environments.`) | Go (`client.Beta.Environments.`) |
| --- | --- |
| `create` | `New` |
| `retrieve` | `Get` |
| `update` | `Update` |
| `list` | `List` |
| `delete` | `Delete` |
| `archive` | `Archive` |

The first two rows are where a port goes wrong, since `create` becomes `New` and `retrieve` becomes `Get`. When testing the ported code, the engineer should aim `Archive` only at a disposable environment. Archiving is terminal in every language, because the API has no unarchive.